A release manager has two items going out this week. One is a feature switched on quietly, with no announcement. The other comes with a landing page that calls the product faster than before. She wants to know which needs its wording checked.

The Eight-Category Launch Review Framework in Anthropic's `product-legal` plugin (anthropics/claude-for-legal) answers through its seventh category, marketing claims. The key question is "Any claims that need substantiation?"

The category is auto-skipped when there is no marketing component, and the framework's examples are a silent launch, an internal feature and a flag flip. Her quiet release fits that condition. The launch with the landing page has a marketing component, so the category applies. The framework lists no checks or common findings of its own here and instead refers to the marketing-claims-review skill.